**Sending links from your phone to a task on your computer**

Suppose you message a Cowork task on your computer from another device, either your phone or the web. Every link in the message text can be fetched with no prompt. Pages that turn up in Claude's own web search are also fetched unprompted, though only in some tasks. These are Manual mode rules in the latest version of Claude Desktop. Expect possible differences in older versions and cloud tasks; deployments on an organization's own model provider use other rules.